**Worked Example: Taking an MCP Server to Claude's Connectors Directory**

Consider a developer who wants to make an application available to Claude through the Model Context Protocol (MCP), using the MCP 2026-07-28 spec release.

**Choosing where to host.** The release has a stateless core: MCP changed from a bidirectional stateful protocol to a request/response model. The developer can therefore deploy the server on serverless or edge infrastructure. Anthropic says this change makes it simpler to build MCP servers for Claude and to scale their usage as more people adopt them.

**Submitting to the directory.** The developer submits the server to Claude's connectors directory. According to Anthropic, that directory listed over 950 MCP servers as of July 28, 2026, used by millions of people every day.

**Monitoring after publication.** Once the connector is published in the directory, Claude's observability feature for connector developers provides a dashboard of its performance across Claude product surfaces. If responses are slow or calls fail, the developer uses the dashboard to diagnose latency and errors. The same dashboard tracks adoption and breaks down usage by product.

**What Anthropic said to expect.** On July 28, 2026, the company said that the stateless core, together with the release's standardized extensions and hardened auth, would help developers bring more applications to Claude with a lower-friction, more consistent experience for end users. Anthropic added that it would continue to invest in MCP as an open standard with the community, and in Claude features that make MCP more accessible and effective in production.